`connector-researcher` and `connector-validator` are two agents in the DataHub Skills plugin on the Claude marketplace. `connector-researcher` researches source systems for DataHub connector development: it gathers documentation, finds similar connectors, identifies entity mappings and assesses implementation complexity. `connector-validator` runs provided validation scripts, analyzes their output and reports results for connector verification steps, such as extraction verification, capability checks and code quality gates.